**Halting a Claude Code background session**

When a session that Claude Code is running in the background should no longer continue, it can be halted from the terminal using its ID. Two spellings are accepted for this, `claude stop` and `claude kill`. For a background session with the ID `7c5dcf5d`, the line is `claude stop 7c5dcf5d`. Taking a session off the list is a separate command, `claude rm <id>`.